**We're a small shop handling ads for a handful of clients. Can the AdWhispr plugin for Claude juggle all of them, or do I need a separate conversation for each?**

One chat is enough. The AdWhispr Ads & Marketing Agent plugin includes an item called `agency-multi-account`, which its Claude marketplace listing describes as running several clients' ad accounts from one chat. It lets you see every connected account and review each client's performance in turn. When it comes to edits, the listing says that it applies approved changes account by account "without mixing them up".